# Code review: scripts that touch Claude Code Desktop's scheduled task files

A teammate submitted a prompt file and a cleanup note for local scheduled tasks in Claude Code Desktop, the tasks that start Claude sessions on your own machine.

```markdown
---
name: dependency-audit
description: Check for dependency updates
schedule: "0 9 * * 1"
---

Check the project's dependencies for available updates.
```

**Comment 1: drop the `schedule` line.** The frontmatter of a task's `SKILL.md` is for `name` and `description`, and the body is the prompt. Schedule, folder and enabled state don't live in this file. Set them in the task's **Edit** form or ask Claude in a local Desktop session.

**Comment 2: editing the body is fine.** Changing the prompt on disk is supported, and the change takes effect on the next run.

The cleanup note read: "Click **Delete** and everything is gone. To edit a prompt, always use this path."

```bash
$EDITOR ~/.claude/scheduled-tasks/dependency-audit/SKILL.md
```

**Comment 3: the path isn't universal.** For anyone who sets `CLAUDE_CONFIG_DIR`, the file sits at `scheduled-tasks/dependency-audit/SKILL.md` under that directory:

```bash
dir="${CLAUDE_CONFIG_DIR:-$HOME/.claude}/scheduled-tasks/dependency-audit"
$EDITOR "$dir/SKILL.md"
```

**Comment 4: "everything is gone" is wrong twice.** Deleting removes the task, but Desktop archives the sessions it created rather than deleting them. The folder containing `SKILL.md` also remains, and getting rid of it is up to you:

```bash
rm -r "$dir"
```